**On turn 6 my app removes a tool the user no longer needs. Claude Opus 5.5 is what we run today. Anything to worry about on Claude Fable 5.2?**

Yes. Claude Fable 5.2 gives each request a prefix check, which looks for changes to the earlier part of the conversation. It fails when you change `system`, `tools` or earlier messages mid-conversation and then send thinking blocks back. Removing a tool on turn 6 changes `tools`, so a request that also returns thinking blocks receives a 400 error. Test code that comes from Claude Opus 5.5 before you switch, to find the requests that fail. Teams coming from Claude Opus 5.6 are in a different position: code that passes the prefix check there needs no second test, because Claude Fable 5.2 checks for the same edits.